To trace a checkout bug, the developer of a concert-merchandise store planned to run one agent on the storefront code, a second on the API code, and shuttle notes between them by hand. He assumed each run could see just one codebase.

A Claude Managed Agents session accepts more than one GitHub repository. In Go, each repository is another `OfGitHubRepository` entry in the resources slice, and the example below gives each its own mount path so they sit side by side. Every entry sets an `AuthorizationToken`.

```go
resources := []anthropic.BetaSessionNewParamsResourceUnion{
    {
        OfGitHubRepository: &anthropic.BetaManagedAgentsGitHubRepositoryResourceParams{
            URL:                "https://github.com/org/frontend",
            MountPath:          anthropic.String("/workspace/frontend"),
            AuthorizationToken: "ghp_your_github_token",
        },
    },
    {
        OfGitHubRepository: &anthropic.BetaManagedAgentsGitHubRepositoryResourceParams{
            URL:                "https://github.com/org/backend",
            MountPath:          anthropic.String("/workspace/backend"),
            AuthorizationToken: "ghp_your_github_token",
        },
    },
}
```

Setting `Resources: resources` in `anthropic.BetaSessionNewParams` and calling `client.Beta.Sessions.New` gives one session both directories.